`agent-overview.html`, styled by `overview.css`, is the spec-sheet page generated by Anthropic's launch-your-agent skill. It is a static view of every Claude Managed Agents primitive in use: agent, rubric, tools, connections, memory, schedule, evals and next directions. The skill has Claude Code write the HTML once after the interview, then edit only the slots that change, namely the status pill, IDs, run-log rows and verdicts. It is not a script the founder runs, and live observability stays in the Console.